**Our chat product sends fast mode requests to Claude Opus 5.6, and an internal tool in the same organization sends them to Claude Opus 5.5. Can one crowd out the other?**

Yes, it can. On platforms where both models have fast mode, Claude Opus 5.6 and Claude Opus 5.5 draw from a single fast mode rate limit. Requests sent with `speed: "fast"` to either model use up the same allowance, so a busy internal tool leaves less room for the chat product. Size the two workloads together. When their combined traffic goes over the shared limit, the Claude API answers with a 429 error carrying a `retry-after` header. You can follow usage through the `anthropic-fast-*` response headers.